Data retrieved through Claude's Google Workspace connectors (Gmail, Google Calendar, and Google Drive) is stored on Anthropic servers and protected by Anthropic's security infrastructure. It is retained with its associated chat. Deleting that chat therefore deletes the retrieved data, whether it came from emails, calendar events, or documents.